`deleteZoomRecording` is the function in the Zoom plugin's Recording Download Pipeline guide that removes a meeting's cloud recordings from Zoom after a successful upload to your own storage. It sends a DELETE request to the meeting's `recordings` endpoint, with the encoded meeting UUID in the path and a Bearer access token in the `Authorization` header.

```javascript
await axios.delete(
  `https://api.zoom.us/v2/meetings/${encodedUuid}/recordings`,
  {
    params: { action: 'trash' },
    headers: { 'Authorization': `Bearer ${accessToken}` }
  }
);
```